# The `requests` array in Create a Message Batch

`requests` is the body parameter of `POST /v1/messages/batches` in the Claude Message Batches API. It is an array of objects with at least 1 and at most 100,000 items, and each item is an individual request to create a Message. An item has a `custom_id` string and a `params` object containing the Messages API creation parameters for that request. In this example, `MODEL_ID` is a placeholder for the model to use.

```json
{
  "requests": [
    {
      "custom_id": "request-1",
      "params": {
        "model": "MODEL_ID",
        "max_tokens": 1024,
        "messages": [{"role": "user", "content": "Hello, Claude"}]
      }
    }
  ]
}
```